**Check before replacing history with a summary**

Code that trims a long Claude API conversation should confirm that a summary was actually written before it discards the original messages. Safeguards can decline the summary-writing call, and fallback doesn't run to produce one afterward. The originals must then be kept. A `stop_reason` of `refusal` with no summary marks this outcome in compaction, and under threshold compaction a `compaction` block with `null` in its `content` shows it too.